A user of a patent search tool asked for a comparison across a large set of filings. The agent responded by writing a script and fanning the work out to many helper agents, although nobody had told it to. The tool's developer suspects a bug.

The behavior is expected on self-hosted Claude Managed Agents. The feature involved is dynamic workflows (beta), in which an agent's script starts many agents and the server runs it in the background as a workflow run. An agent whose multiagent type is `multiagent_20261001` has workflows unless its definition turns them off, and it can start a run without being asked.

The developer should check the agent's multiagent type. If it is `multiagent_20261001` and the fan-out is unwanted, he turns workflows off in the agent's workflow settings.